# Porting note: Claude Tag audit code across SDK languages

Teams that move a Claude Tag audit from Python to Java, PHP, C# or Go need to rename two identifiers. The Claude Tag API is in beta and serves Claude Enterprise organizations only.

The Python starting point reads the settings that apply in one Slack channel, including values inherited from higher levels:

```python
client = anthropic.Anthropic()

channel = client.beta.organization.claude_tag.slack_channels.retrieve(
    "slch_011CZkZmRt4vNq8sHbYw2KdX",
    include_inherited=True,
)

print(channel.settings.instructions)
```

| Language | Inheritance parameter | Workspace's Slack ID field |
|---|---|---|
| Python | `include_inherited` | `slack.workspace_id` |
| Java | `includeInherited` | `slack.workspaceId` |
| PHP | `includeInherited` | `slack.workspaceID` |
| C# | `IncludeInherited` | `Slack.WorkspaceID` |
| Go | `IncludeInherited` | `Slack.WorkspaceID` |

Java and PHP share the parameter spelling but differ in the capitalization of the ID field.

The logic stays the same in every language:

- **Single channel.** The `slch_` ID comes from a lookup by Slack ID. Within a Slack Enterprise Grid, try the Grid's ID as well. If the lookup comes back with nothing, fall back to reading the workspace with inherited values.
- **Whole organization.** Begin with List Slack Workspaces, then run List Slack Channels for each workspace. Set the inheritance parameter to `true` on both calls and read all pages.
- **Workspace argument.** List Slack Channels expects the value from the table's last column rather than the workspace's `slws_` ID.
- **Enterprise Grid.** An organization with a connected Grid also lists the channels stored under the Grid's ID.